**Off, Only start new sessions, and Keep off in Claude Desktop**

**Off** and **Only start new sessions** are the values of Claude Desktop's **Use Remote Control from your phone and other devices** dropdown that stop new Desktop sessions on the computer from connecting to Remote Control, the feature that shows sessions on your other devices. Turning off the **Connect new sessions to Remote Control** switch does the same, as does selecting **Keep off** if Desktop asks whether to connect new sessions. Once you make one of these choices, sessions you start in Desktop don't connect automatically, even when the `remoteControlAtStartup` setting says to.